**Q: Which key does the `ant` CLI want when it talks to my own Kubernetes install of self-hosted Claude Managed Agents? I figured it's my `sk-ant-...` Claude API key.**

It wants the server API key, which is a different value. Your Claude API key is what the server uses for model calls. The server API key was generated during the install and lives in the `cma-server-keys` Secret, under `CMA_SERVER__API_KEY`.

With the server's port 8400 forwarded to `127.0.0.1`, set two environment variables:

```bash
export ANTHROPIC_BASE_URL=http://127.0.0.1:8400
export ANTHROPIC_API_KEY=$(kubectl -n cma-server get secret cma-server-keys -o jsonpath='{.data.CMA_SERVER__API_KEY}' | base64 -d)
```

The first points `ant` at the forwarded port, and the second reads and decodes the key. These names apply to a new install. A server values file containing `earlierNames: true` uses different names.